**How do I adopt an existing Claude Tag channel in Terraform without losing what's configured on it?**

Import it before you apply anything. Importing the channel or workspace lets you see its stored settings and keep them. The plan alone isn't enough: it warns that settings will be cleared, yet it doesn't show the values at stake.

The first apply clears any of `enabled`, `instructions`, `model`, `environment_id` and `guest_policy` that you left out. For `anthropic_beta_claude_tag_slack_workspace` that is always so. For `anthropic_beta_claude_tag_slack_channel` it happens when the channel is already set up, which is your case. Adding a setting to `ignore_changes` doesn't help here, as it has no effect on the first apply, and cleared values can't be recovered. Claude Tag's API is in beta for Claude Enterprise organizations only.